**An archive of 600 reports lands on an agent built to delegate**

A Claude Managed Agents (beta) coordinator that splits jobs among a roster of subagents may one day be handed 600 reports. At that size the roster is no longer the stronger tool. The agent should be ready in two ways: its `multiagent` block carries the setting below, and its `system` prompt has a sentence stating when to begin a run.

```python
"workflows": {"type": "enabled"}
```

The feature this turns on is dynamic workflows, and it belongs on every agent whose work breaks into independent parts.